Anyone in your workspace who uploads a new version of a Skill can change a live agent's behavior at once, if that agent's Claude Messages API requests omit `version` or send `"latest"`. Both settings resolve to the newest version of the Agent Skill. Suppose a colleague publishes an experimental revision of an invoice-formatting Skill: unpinned production traffic starts using it immediately. The safeguard is version pinning, in which each Skill in `container` names one specific version.